Seeing `{}` beside an extension identifier in Model Context Protocol (MCP) revision `2026-07-28` capabilities does not mean the extension is switched off: it means the party supports the extension and has no further settings to state. Where settings do appear, such as `"mimeTypes": ["text/html;profile=mcp-app"]` under `io.modelcontextprotocol/ui` (the MCP Apps extension), their shape is defined by the extension itself. This per-extension value in the `extensions` map is called the settings object.